After a weather-data company redeployed its hosted Model Context Protocol (MCP) server, two customers filed different complaints. A farm co-op's client gets `400 Bad Request`, and a sailing club's client dies on its opening `GET`. The on-call engineer assumes there are two separate faults.

Both have one cause. The new server is modern-only (revision `2026-07-28` and later, with per-request metadata), and both clients are legacy (revision `2025-11-25` or earlier, built on the `initialize` handshake). Over HTTP, a legacy client's request is missing the required headers, so server validation rejects it with `400 Bad Request`. A client on the deprecated HTTP+SSE transport fails at its opening `GET` instead. Legacy clients have no fall-forward mechanism. The company can restore service by running a dual-era server, which supports both modern and legacy versions.